When a user joins or leaves a session, or when video, audio or share changes, a custom Android video interface has to reflect it. In a Zoom Video SDK app, the way to do so is to bind the SDK's events for those changes to the app's UI state. This binding is described in the Android Video SDK skill of the Zoom plugin, a partner-built Claude plugin in Anthropic's knowledge-work-plugins GitHub repository, which is aimed at apps that do not use the Zoom Meeting UI.